**Q: A sample I found handles a tool called `str_replace_editor` and has an `undo_edit` branch. My own code uses `str_replace_based_edit_tool` and has no undo. Is one of us wrong?**

Probably neither; you're looking at two versions of Claude's Text Editor Tool. The sample targets `text_editor_20250124`, the version for Claude models earlier than Claude 4. In that version the tool is named `str_replace_editor`, and an `undo_edit` command exists in addition to the others.

Your code fits `text_editor_20250728`, the version for Claude 4 and later models, where the name is `str_replace_based_edit_tool` and the commands to handle are `view`, `str_replace`, `create` and `insert`. Pick the version that matches your model, then use that version's tool name and commands in your handler.